"Finished," says the notification, and the builder of a houseplant-care advisor is ready to read the new score. Her eval has 40 cases with 3 repetitions each, and it ran in the background as part of `/claude-api hillclimb`, the flow that improves a Claude app through repeated eval rounds.

The notification reports that the runner exited, and the flow checks the disk before trusting it. Two things are verified in the round's `vN/` directory:

- `vN/results.jsonl` should have N×R rows, meaning cases times repetitions, which here is 120.
- `vN/summary.json` should exist.

Suppose the file holds only 104 rows. The fix is to re-launch the same command, since resume is idempotent at (case, rep) and continues from where it stopped. Only after the run is verified does the flow regenerate `report.html` and report the score and the path.